The "Unshare" option in Claude's Shared chats modal revokes access to the last snapshot shared for a given chat. It appears next to each chat in the list. To reach the modal, go to Settings > Privacy, find the Your data section, and click "Manage" next to Shared chats.